A company's revenue is broken down two ways in the Financial Analysis pages of the DOCX report: by product and by region. The product view is a 20-30 row table covering historical years, projected years, % of Total and year-over-year growth, while the regional view is a 15-20 row table of historical and projected years. Both come from the Revenue Model tab of the Excel financial model, and each accompanies a mandatory chart. These are the Revenue by Product and Revenue by Geography items in Phase C of Task 5 of the initiating-coverage skill in Anthropic's financial-services repository.